**The thinking setting: change it between turns (Claude API tool use)**

The thinking setting, sent in the `thinking` request parameter, should be changed only between turns of a conversation. During a tool loop, when Claude is calling tools and your code is returning their results, a change can lead the API to drop thinking for that request. No error is returned, so error handling won't catch it. The visible symptom is a response that has no thinking block.